Measuring the accuracy of a Claude moderation prompt does not call for a separate evaluation method. Deciding whether a user's post should be flagged amounts to sorting it into a class, so the evaluation techniques used for classifiers carry over. For those techniques, Anthropic points developers to the Claude Cookbook's classification recipe, which serves as the reference when evaluating a content moderation system.